In the test suite of a pet-adoption matching site, a fixture builds a fake network layer so that tests never reach Claude for real. Since the upgrade to the `anthropic` Python SDK 1.x, the fixture fails with `TypeError` the moment it creates the `Anthropic` client.

The fixture passes an `httpx.Client` as `http_client=`. In 1.x, an old-`httpx` client passed that way raises `TypeError` at construction, because the SDK now runs on `httpx2`, the API-compatible fork of `httpx`. Every HTTP object handed to the SDK must come from `httpx2`:

- `Timeout` and `Limits`
- transports: `HTTPTransport`, `AsyncHTTPTransport` and `MockTransport`
- whole clients: `Client` or `AsyncClient` given as `http_client=`

The repair is to build both the fixture's `MockTransport` and its `Client` from `httpx2`. Since this test module uses `httpx` only for the SDK, one changed line does it:

```python
import httpx2 as httpx
```